**In self-hosted Claude Managed Agents on Kubernetes, do I configure the sandbox runtime in one place and the node placement in another?**

One object covers both. A Kubernetes RuntimeClass selects the runtime for sandbox pods and also the nodes that they run on. In the class used for `runc`, the standard container runtime, the `handler: runc` line picks the runtime. The `scheduling` block picks the nodes, using a `nodeSelector` on `cma.anthropic.com/sandbox-node: "true"` and a toleration for the matching `NoSchedule` taint. You label and taint the nodes first, create the class, and then name it under `runtimeClass` in the sandbox values file, `cma-values.yaml`.